**Q: If I watch the Claude Code trusted devices entry in the feed, does that cover Cowork as well?**

No, trusted device settings are recorded per product. The Compliance API's `GET /v1/compliance/activities` returns `ClaudeOrganizationSettingsUpdated` activities whose `updates` array lists the settings that changed, and two different `type` values apply here. A change to the Claude Code trusted devices setting uses `"claude_code_trusted_devices_required"`. A change to the Cowork trusted devices enforcement setting uses `"cowork_trusted_devices_required"`.

```json
{
  "type": "cowork_trusted_devices_required",
  "previous_value": false,
  "current_value": true
}
```

For either product, `current_value` and `previous_value` are optional and contain a boolean or null. To follow both products, match both identifiers; the Cowork one starts with `cowork_`, so a `claude_code_` prefix filter skips it.